When last quarter's report is no longer needed in any Messages API request, it still occupies Claude Files API storage, because an upload persists until it is deleted or reaches its optional expiry. A TypeScript program removes it on demand by passing the file's ID to `client.files.delete`. The method needs version 0.119.0 or later of `@anthropic-ai/sdk` and runs without a beta header. Amazon Bedrock and Google Vertex AI have no Files API, so the call doesn't apply there.

```typescript
import Anthropic from "@anthropic-ai/sdk";

const client = new Anthropic();
const oldReportId = "file_011CNha8iCJcU1wXNR6q4V8w";
await client.files.delete(oldReportId);
```